The terminology of async tools on the Messages API (Claude Opus 4.8 and newer models) sorts every `tool_result` block along two separate lines.

- Timing: the first result sits in the `user` message right after the call, and a late result is any later one for the same call.
- Effect: a running result has `status: "running"` and leaves the call open, and a final result is any other block and ends the call.

Two combinations carry extra meaning. A first result that is running makes the call an async call, and a late result that is running is a progress update.